The Meeting SDK iOS 5-Minute Preflight Runbook, from the partner-built Zoom plugin for Claude, opens with a check called "Confirm Integration Surface". The developer confirms that the app is a Meeting SDK embed path for iOS and not an app that relies only on a REST `join_url`. Under the same check, the runbook notes that wrapper platforms, which it lists as Web, React Native and Electron, require extra runtime and bridge checks.